**Reading one header from a raw response**

*First week with the Claude C# SDK. I want to print how many requests I have left. Which method pulls a specific header off the response?*

`TryGetHeaderValues` does that. It is available on the raw response, meaning the HTTP response you receive when you place `WithRawResponse` after the client. Give it the header name and an `out` variable:

```csharp
using var response = await client.WithRawResponse.Messages.Create(new MessageCreateParams
{
    Model = "claude-opus-5-6",
    MaxTokens = 1024,
    Messages = [new UserMessageParam { Content = "Hello" }],
});

if (response.TryGetHeaderValues("anthropic-ratelimit-requests-remaining", out var values))
{
    Console.WriteLine(string.Join(", ", values));
}
```

The result goes in an `if`, and `string.Join` combines `values` into one printable line.